**Q: If a new risk turns up mid-trial, people already enrolled have to consent again. Is that how Anthropic's clinical-trial-protocol skill writes it?**

Yes. Subsection 8.3.7 of the clinical-trial-protocol skill (anthropics/healthcare repository) says that when new risks are identified, the informed consent form is amended and submitted to the IRB for approval, enrolled participants go through re-consent, and new participants sign the updated form.

Investigators inform participants in three situations: new safety information may affect risk/benefit or willingness to participate, a SUSAR (Suspected Unexpected Serious Adverse Reaction) occurs at this or another site, or the protocol is amended to address new risks. Participants get a written summary and a chance to ask questions, and the notification is documented in study records. They always keep the right to withdraw.